The `Failed to connect` status for an MCP (Model Context Protocol) server in Claude Code comes with failure detail, and that detail is the place to start. Two shell commands print it:

```bash
claude mcp list
claude mcp get <name>
```

Both show the HTTP status or error code along with any error text the server sent back. That text often names the problem outright, for example a missing header or a rejected token. Versions of Claude Code before v2.1.219 showed only the bare status, so finding the cause there meant testing the URL with curl or running the server's command by hand.